**We use Claude Enterprise. A Claude Platform user told me you have to be an "Organization Admin" to set up an AWS KMS key. Same for us?**

No, the required role depends on the product. Organization Admin is the role for Claude Platform. On Claude Enterprise, the person setting up customer-managed encryption keys (CMEK) with AWS KMS must be an Owner or Primary Owner.

Holding the right role isn't enough by itself, because the organization has three prerequisites of its own:

- CMEK is turned on for the organization.
- The Compliance API is on.
- Anthropic has approved the organization for Access Transparency.

Confirm all three before you start the setup.